Each time marketing wants visitors to start in a different bot flow, a front-end developer at a travel agency has to ship a new release. He also wants the chat to behave one way on the booking page and another way on the help page.

The virtual-agent skill in the Zoom plugin, a partner-built Claude plugin in anthropics/knowledge-work-plugins, addresses both wishes in its website campaign entry scenario for Zoom Virtual Agent. For routing, it recommends the campaign embed snippet, because the snippet controls where the bot initially routes a visitor without a code redeploy. For behavior that differs from page to page, it recommends four methods: `show()`, `hide()`, `open()` and `close()`. The developer could place the snippet on the site and then call `hide()` in the booking page's script and `open()` in the help page's script.